**How to run a complex task in Claude Code without wasting tokens**

Claude Code charges by token consumption, and on long tasks tokens are wasted when work heads down the wrong path. These steps limit that waste.

1. **State the task precisely.** A request such as "improve this codebase" sends Claude scanning broadly. A request such as "add input validation to the login function in auth.ts" names the target, so Claude reads few files.

2. **Begin in plan mode.** Before any implementation, plan mode has Claude explore the codebase and propose an approach for your approval. Rejecting a mistaken plan at this point spares you the expensive re-work of undoing an implementation that started in the wrong direction.

3. **Supply something to check against.** Put test cases in the prompt, paste screenshots, or describe the expected output. With a verification target, Claude can check its own work and find problems before you have to ask for fixes.

4. **Build in small steps.** Write one file, test it, and only then move on. Issues surface early this way.

5. **Interrupt as soon as the work drifts.** Pressing Escape halts Claude immediately. To go back to an earlier state, run `/rewind` or tap Escape twice; either restores both the conversation and the code to a previous checkpoint.

Steps 1 and 2 steer Claude before it writes code, steps 3 and 4 expose errors as code appears, and step 5 is the way out when a wrong turn happens anyway.